**Q: Setting up our own storage bucket isn't something we can take on this quarter. With Enterprise Data Controls on Claude Platform, are there any knobs left for us to turn?**

There are two. A workspace with Enterprise Data Controls stays on Anthropic-managed storage, and on Claude Platform you can add control over your data by:

1. Using a customer-managed key.
2. Turning off Anthropic Human Review.

The workspace is still on Anthropic-managed storage with these options in place, so Anthropic stores encrypted copies of its prompts and responses. That means it isn't on Enterprise Frontier Safeguards (EFS), the beta Zero Data Retention offering that writes Sealed Safety Data to storage you own.